**My Claude Managed Agents agent pulls log dumps from a log-search MCP server, and some results are enormous. Is there a size where the model stops seeing the whole thing inline?**

Yes, the cutoff is 100,000 characters, which is about 25,000 tokens. In Claude Managed Agents (beta), any output from a Model Context Protocol (MCP) tool that goes over that size is automatically saved to a file in the sandbox. The model gets a truncated preview in place of the full result, together with the path of the saved file. The rest of the log dump is still available, because the model can open that path and read the complete content from the file.